**The `id` field of a `SkillVersion`**

In the `SkillVersion` object that the Claude API returns from Create Skill Version (`POST /v1/skills/{skill_id}/versions`), `id` is a string that uniquely identifies that Skill Version. It does two jobs: it addresses the version in paths, and it pins the version in references. The object also carries a separate `skill_id` field alongside it.